During a design review, a committee member points at a stability score above 40 and says the textbook calls such a protein unstable. The presenting scientist has to decide whether to cut the candidate.

The score is the instability index, a number computed from sequence, and the binder-gauntlet back-tests in Anthropic's anthropics/life-sciences repository checked it against real products. They found that it exceeded its textbook cut-off of 40 for ten of the sixteen marketed or clinical reference proteins, whose values ranged from 11.5 to 65.1. A cut-off that most of those proteins cross does not discriminate, and the descriptor list says the index is "shown because it is asked for, not because it discriminates."

The back-tests page's instruction is to show it because reviewers ask, and not to act on it. The scientist can leave the value in the dossier and keep the candidate.